# Protected Health Information and EFS Eligibility

Protected health information (PHI) shapes the earliest decisions of a company that plans to offer Enterprise Frontier Safeguards (EFS) to customers on Claude Platform. The basic rule is short: an organization that processes PHI doesn't get EFS.

The Verification Portal (portal.anthropic.com) lets an admin confirm that an organization doesn't process PHI. That statement has a lasting cost, since it rules out HIPAA readiness for the organization in question. It is one of three portal choices that are hard or impossible to reverse; the other two are selecting **Customer use** and linking the company's internal organization.

For this reason the planning precedes the acceptance of the EFS terms. A company whose customers send traffic that includes PHI first works out how to split that traffic. Every company, PHI or not, should also read up on two subjects beforehand: what changes once it has access to EFS, and what can block EFS for its internal organization.

What happens next depends on the portal's offer. It may create or link another organization for customer use, and the remaining setup steps then move to that organization. It may instead offer none, and if the existing organization processes PHI, the admin goes no further and asks the Anthropic account team.

A stricter rule applies when two arrangements coincide: a Business Associate Agreement (BAA) with Anthropic and Legacy Zero Data Retention (ZDR). A company with both uses EFS in a new organization. It doesn't confirm that its current organization is free of PHI, and the route makes no difference, whether that is the Verification Portal or a request through the account team.